Across four model families, Claude Platform offers a way to retry a refused request on another model without a second caching charge. Three Fable models qualify (`claude-fable-5`, `claude-fable-5-1`, `claude-fable-5-2`), along with two Mythos models (`claude-mythos-5-1`, `claude-mythos-5-2`), three Opus models (`claude-opus-5`, `claude-opus-5-5`, `claude-opus-5-6`) and two Sonnet models (`claude-sonnet-5-5`, `claude-sonnet-5-6`). These are the supported models of fallback credit, which is in beta under the header `fallback-credit-2026-07-01`.